**`allowed_domains` as an exclusive list, `blocked_domains` as a deny list**

`allowed_domains`, placed on a `web_search` or `web_fetch` entry in the `configs` of the agent toolset, tells Claude Managed Agents (beta header `managed-agents-2026-04-01`) that the listed hosts are the only ones this tool can reach. Its counterpart, `blocked_domains`, names hosts that the tool can never reach. A single entry carries one list or the other. The API rejects an entry that sets both.

A `configs` entry in Python:

```python
{
    "name": "web_search",
    "allowed_domains": ["docs.example.com", "arxiv.org"],
}
```